Two Claude API failures involving thinking blocks can be told apart by their wording. An error saying a block is bound to a different conversation comes from the prefix check. A 400 `invalid_request_error` saying `thinking` or `redacted_thinking` blocks "cannot be modified" means the resent blocks differ from the original response, and it can persist after you set `prefix_mismatch_behavior`.